Pressing `Esc` while Claude works in Claude Code ends the turn without running the `Stop` hook. To keep a record of turns cut short this way, or to tidy up after one, register a hook for the `Interrupt` event, which covers interrupts that end Claude's turn in the main conversation. The event needs Claude Code v2.1.335 or later. Apart from `terminalSequence`, the output that such a hook returns is ignored, and so is its exit code.